Two questions come before giving Claude an extra browser ability on the Claude API: does your executor, the code performing the actions, implement it, and does the task need it? Only if both answers are yes should you switch on an off-by-default member through `configs`, as with file upload here:

```json
{"type": "browser_toolset_20260801", "configs": {"file_upload": {"enabled": true}}}
```

The four members that are off by default are `javascript_exec`, `file_upload`, `read_console` and `read_network`. Restrict `javascript_exec` to sessions without credentials, because it has the full privileges of the page.